**I added my own connector to Claude, and the card for my iOS widget says it "Can't reach" it. What do I fix?**

Change the name. When a custom Claude for iOS widget's card says it "Can't reach" a connector (a connected app) that you added yourself, give the connector a short, plain name and try again. A separate limit applies to outside websites: some widgets can't use sites that need a key. Connectors that start Claude Code sessions can't be used by a widget either. Custom Home Screen widgets are in beta on the Pro, Max, and Ultra plans.